Without joining a channel to assess it, the Claude app in Slack can still recommend public channels where it might be added. It draws on the names, topics and purposes of public channels along with public-channel search. In a Claude Tag setup, such recommendations reach the person who connected the workspace by direct message, roughly once a week, and any one of those messages lets that person turn them off. This recurring direct message is the weekly suggestion message.